Editing single sign-on, changing the IP allowlist or session settings, managing domains, configuring provisioning, and building groups and roles all fall under one admin permission area on Claude Enterprise plans. A custom role can instead grant a look-only version, which displays the SSO and SAML setup, verified domains and domain memberships, IP allowlist, session settings, provisioning settings, and the definitions of groups and roles. The area is named Identity & Access; "Can manage" unlocks the edits and "Can view" gives the read-only picture.